**Q: We raised Claude Sonnet 5.5 to `xhigh` effort, and now it finishes the job and then keeps reviewing on its own. What's going on, and can I rein it in?**

That is known behavior. At the `xhigh` and `max` levels of the `effort` parameter, Claude Sonnet 5.5 can begin its own rounds of review once a task is done. Those rounds use additional time and tokens.

The fix is a system prompt addition. Open the Prompting Claude Sonnet 5.5 guide, find the heading "Thoroughness at `xhigh` and `max` effort", and add the prompt given there to your system prompt. It keeps that work on the task you assigned.